Snow reports for a ski resort's website are drafted by a small service on Cloud Functions. Its developer wants the function to reach the Claude API as the Google service account it already runs under, and is unsure where to begin on Anthropic's side.

The fit is Workload Identity Federation (WIF), which exchanges a Google-signed identity token for a short-lived Claude API access token. Setup begins in the Claude Console at `platform.claude.com/keys/workload-identity`, the Workload identity page. Click **Connect workload**, then pick the **Google Cloud** tile. A wizard creates three resources: the federation issuer, an Anthropic service account, and the federation rule that binds the Google account to it. The developer needs permission to create those three in the organization. The same values can be sent to the Admin API instead. Anyone using Claude Models on Google Cloud (Anthropic managed) skips this setup and authenticates with Google Cloud credentials.